**One-question-at-a-time agents (Claude Managed Agents, beta)**

A one-question-at-a-time agent answers questions or solves problems individually; examples are Q&A over documents, a tutoring solver and a support agent. In Claude Managed Agents, such an agent should work out each answer itself. It should not have a roster (a list of subagents) of extra solvers, checkers, voters or auditors that redo or grade the same answer, because each extra pass multiplies the cost of every answer. A strong emphasis on accuracy does not change this guidance.